Two tool names refer to agreements in the set that Claude can use for contract work in a chat: `lumin_post_agreement` and `lumin_get_agreement_file`. They appear in a list of 16 tools that also covers templates, signature requests, files and workspace information. The list belongs to Lumin, the plugin on the Claude marketplace that handles contracts and e-signatures in Lumin.